**I'm about to start using AI on my research. Should I just dive in and paste things? My first tries gave pretty bland answers.**

Do some planning first. The Claude Academy course AI Fluency for Scientists (beta) advises that, before you give an AI your work, you develop a plan for how you will collaborate with it and set rules for what data you feel comfortable sharing. The bland answers have a likely explanation too: AIs tend to give generic answers unless they have context about your work. The course covers what an AI needs to know to be helpful, such as your research, methods and goals, and how to make that context persist between sessions.